Up to 15 minutes is how long some Amazon Bedrock requests wait since Claude Code 2.1.354, and they also retry less. Two kinds of request are affected: those sent with betas off and those sent after a failed stream. Setting `CLAUDE_CODE_RETRY_WATCHDOG` exempts them from the new behavior. A user who wants to reverse the change can set the following variable and value:

```
CLAUDE_STREAM_IDLE_TIMEOUT_MS=300000
```